`time.sleep(10)` sets the polling rhythm in Anthropic's end-to-end Python example for the Claude Message Batches API. The loop fetches the batch with `client.messages.batches.retrieve(batch.id)`, leaves when `processing_status` equals `"ended"`, and otherwise pauses 10 seconds before asking again. The call to `client.messages.batches.results(batch.id)` sits below the loop, so it runs only once the batch has ended.

```python
while True:
    batch = client.messages.batches.retrieve(batch.id)
    if batch.processing_status == "ended":
        break
    time.sleep(10)

for result in client.messages.batches.results(batch.id):
    print(result.custom_id, result.result.type)
```